**Worked example: from reps to a `PairedDelta` in hillclimb**

Suppose a hillclimb run (state schema v2) scores a baseline and a variant `v1` on one float metric. Each repetition of a case is stored as a `RepResult`, whose `scores` object maps metric ids to numbers. With `rep` omitted, the array position supplies the 0-based index. The illustrative scores are:

| Case | Baseline reps | `v1` reps | Delta |
|---|---|---|---|
| A | 2, 4 | 4, 4 | 4 − 3 = 1 |
| B | 6, 6 | 7, 8 | 7.5 − 6 = 1.5 |
| C | 8, 8 | 9, 9 | 9 − 8 = 1 |
| D | 5, 5 | not run | none |

Each delta is the mean of the `v1` reps minus the mean of the baseline reps. Case D exists on one side only, so it is not paired and `n` is 3. The `mean` field averages the deltas: (1 + 1.5 + 1) / 3, or about 1.17.

The fields `ci_lo` and `ci_hi` come from a Wald confidence interval over the values 1, 1.5 and 1. If that interval leaves out zero, `significant` is true.

Compare the spreads. Baseline means for the paired cases range from 3 to 8, while the deltas stay between 1 and 1.5. Unpaired intervals, such as those on two `SplitScore` aggregates, carry the wide case-to-case spread and may overlap. The paired test removes that variance, which makes it the more powerful way to detect an improvement like this one.